**Choosing a time slot for an overnight agent where a skipped or doubled run would be a real problem. Any hours to avoid?**

Stay out of the 1–3 AM local window, or run the schedule in UTC. Scheduled deployments in Claude Managed Agents (beta) match cron expressions against literal wall-clock time, which causes two problems when clocks change. A time that doesn't exist on a spring-forward day, like 2 AM, is not triggered, and a time that occurs twice on a fall-back day fires twice.

A 4 AM local slot avoids both:

```json
{
  "type": "cron",
  "expression": "0 4 * * *",
  "timezone": "America/Los_Angeles"
}
```

UTC is the alternative when the job doesn't need to follow local clock time.